# Questions and Answers: Media Formats for Sending Raw Data to Zoom on Windows

The answers below come from the Windows Meeting SDK guide in the Zoom plugin for Claude, found at `partner-built/zoom-plugin` in anthropics/knowledge-work-plugins. "Raw data" here means audio samples and video frames that a program sends into a meeting through a virtual microphone, camera or screen share.

**What encoding does the virtual microphone accept?**
PCM, as signed 16-bit little-endian values, in one channel (mono) or two (stereo).

**Is 22050 Hz one of the listed sample rates?**
No. The guide's required format names 8000, 16000, 32000, 44100 and 48000 Hz.

**Can a WAV file be sent from its first byte?**
The guide says to skip the RIFF header, which occupies the first 44 bytes. The 16-bit signed PCM samples that follow are what the microphone sends.

**What format do share frames use?**
YUV420. The example converts each BGR frame with OpenCV and passes the buffer, the dimensions and the byte count to the share sender:

```cpp
cv::cvtColor(frame, yuv, cv::COLOR_BGR2YUV_I420);
int frameLen = yuv.total() * yuv.elemSize();
share_sender_->sendShareFrame(buffer, width, height, frameLen);
```

**How fast does the share example send?**
It pauses 33 milliseconds after every frame.

**How should a virtual camera pick its resolution and frame rate?**
The SDK offers a suggestion in the `onPropertyChange` callback, delivered as a `VideoSourceCapability` whose `width`, `height` and `frame` fields hold the proposed values. The guide recommends following them so the camera's rate suits the network.